# Decision guide: replacing V2 session code in the TypeScript Agent SDK

The experimental V2 session API is gone from the TypeScript Agent SDK as of 0.3.142. Its replacement is `query()` (the V1 interface) with the session options that it accepts. Which form of `query()` to use depends on what the old code did.

**It asked a single question.** Pass the text as `prompt` and read the result message:

```typescript
import { query } from "@anthropic-ai/claude-agent-sdk";

const q = query({
  prompt: "What is 2 + 2?",
  options: { model: "claude-opus-4-7" }
});

for await (const msg of q) {
  if (msg.type === "result" && msg.subtype === "success") {
    console.log(msg.result);
  }
}
```

**It held a conversation of several turns.** Pass an `AsyncIterable<SDKUserMessage>` as `prompt`. An input generator, written as `async function*`, supplies the user messages. Expect to restructure the code, because it now has to coordinate when the next message is yielded:

```typescript
async function* createInputStream() {
  yield {
    type: "user",
    session_id: "",
    message: { role: "user", content: [{ type: "text", text: "What is 5 + 3?" }] },
    parent_tool_use_id: null
  };
  // further messages are yielded here
}

const q = query({
  prompt: createInputStream(),
  options: { model: "claude-opus-4-7" }
});
```

**It picked up a saved session.** Use `options.resume` to continue that session.

**It cannot be rewritten yet.** Stay on 0.2.x, the final version containing V2, with `npm install @anthropic-ai/claude-agent-sdk@0.2`. No release sits between that line and the removal, since the version number jumped directly from 0.2.x to 0.3.142. Code kept this way relies on an interface that is no longer supported.